**My `1h` report on a chat tag worked until I added project grouping. Now it's a 400. What changed?**

The combination triggered an extra rule. On the Claude usage and cost endpoints (beta, header `analytics-usage-cost-2026-08-24`), grouping by both `tags.claude_apps[<key>]` (a chat and session tag) and `claude_project_id` requires `time_bucket_width` (java, php: `timeBucketWidth`; csharp, go: `TimeBucketWidth`) to be `1d` or not set. This form is allowed:

```
group_by[]=tags.claude_apps[cost_code]&group_by[]=claude_project_id
```

If you set the width to `1d`, `ending_at` is required. The chat tag otherwise follows the grouping limits of a project tag, which is why `1h` worked alone for up to 3 days. The one other difference is that adding any other tag caps the range at 3 days.